An image inventory of a Kubernetes namespace turns up `mcp-proxy` as the proxy for a Claude Enterprise MCP tunnel, with no tunnel client image beside it. That combination matches the research preview's Helm chart 2. Identifying it matters before anyone edits the deployment: while replacing such a tunnel, never change the old install's chart, since with Argo CD or `helm template` nothing prevents chart 3 from taking its place. A new tunnel gets set up alongside instead.